**Q: Go developer here. Every Okta federation snippet I find for Claude is Python. What do I pass the Okta token to in my SDK?**

In the Anthropic Go SDK, use `option.WithFederationTokenProvider()`. It fills the role that `identity_token_provider` plays in Python: it is where your Okta token enters Workload Identity Federation (WIF), the exchange of an Okta JWT for a short-lived Anthropic access token. The name differs in each SDK:

- Python: `identity_token_provider`
- TypeScript: `identityTokenProvider`
- Go: `option.WithFederationTokenProvider()`
- Java: `IdentityTokenConfig`
- C#: `IdentityTokenProvider`
- PHP: `identityProvider`
- Rust: `.identity_token()`

Where the option takes a token provider, have it return a fresh Okta token on each call.